**Q: I'm new to this and just wrote my first status line script for Claude Code. Should I put it straight into settings and see what happens?**

Test it on its own first. A script that exits non-zero or prints nothing just blanks the status line, and a slow one blocks updates, so catch errors and hangs before you configure it. Claude Code passes JSON session data to the script on stdin, which you can imitate with mock input:

```bash
echo '{"model":{"display_name":"Opus"},"workspace":{"current_dir":"/home/user/project"},"context_window":{"used_percentage":25},"session_id":"test-session-abc"}' | ./statusline.sh
```

Check that it finishes quickly, prints to stdout and exits with code 0. Then point the `command` field of your `statusLine` setting at it.